**We have thousands of open CVEs and no good way to rank them. How does Anthropic suggest ordering the queue?**

Anthropic's guidance, "Preparing your security program for AI-accelerated offense," gives a two-step order. Start with the CISA Known Exploited Vulnerabilities (KEV) list, which holds vulnerabilities confirmed to be under active exploitation. After that, patch everything above a threshold you choose in the Exploit Prediction Scoring System (EPSS). EPSS gives a probability, updated daily, that a given Common Vulnerability and Exposure (CVE) will be exploited in the next 30 days. Anthropic says that working through KEV first and then the CVEs above your EPSS threshold will help turn thousands of open CVEs into a manageable queue.